Procurement at a retail company expects to sign up for Claude Enterprise on November 20, 2026. The engineering director has pencilled in free vulnerability scanning until January 20, counting two months from that day.

Her calendar overshoots. The Claude Security launch offer gives Claude Enterprise organizations up to $25,000 in promotional credits in each of two consecutive months, and a new customer's period does start on the sign-up day. However, the offer ends at the end of the day on December 31, 2026 (UTC), even if the two months haven't finished. Organizations that sign up after November 1, 2026 won't get two full months.

With a November 20 start, her first month runs to December 20 and the second is cut off on December 31. After that, Claude Security, which is in beta for Enterprise plans, is charged at direct token cost.